**Q: The Claude Code VS Code extension works fine in our HIPAA-enabled organization, so I assumed it was BAA-covered. We also route some traffic through a gateway and Bedrock. Are we okay?**

Working and covered are different things here. The Claude Code extensions for VS Code and JetBrains are available but not covered under Anthropic's Business Associate Agreement (BAA). The same status applies to Claude Code through an LLM gateway or a custom base URL, and to Claude Code through Amazon Bedrock, Google Cloud's Agent Platform or Microsoft Foundry. All three setups you describe are outside the BAA. Foundry needs care: the Claude API through Microsoft Foundry is eligible with the HIPAA configuration enabled, but Claude Code through Foundry is not covered.